A Go application that handles errors from Claude's web fetch tool can find a code for content that is too large from Anthropic Go SDK 1.72.0, released on 2026-09-10; the code is `content_too_large`, a `web_fetch` tool error code. Five days later, on 2026-09-15, release 1.73.0 extended the same tool with `url_sources`.